**Q: Finance wants a cost model for Claude prompt caching. What input line items should the spreadsheet have?**

A: Three rows cover the input side:

- **Cache writes:** charged when new content is written to the cache, at 25 percent more than base input tokens for the 5-minute TTL (time to live).
- **Cache reads:** charged when cached content is used, at a fraction of the base input price. The fraction differs by model, so make it a per-model cell and don't hardcode one rate.
- **Regular input tokens:** charged for any uncached content.

These map to the usage fields `cache_creation_input_tokens`, `cache_read_input_tokens` and `input_tokens`. No row is needed for `cache_control` breakpoints, which carry no charge of their own.